**Q: If I point Claude Code's `awsCredentialExport` at my script, will my secret key get printed in the session? Also, can the script prompt me?**

The key won't be displayed. `awsCredentialExport` is the Claude Code setting, used with Amazon Bedrock, for a command that prints AWS credentials, and Claude Code captures that output without showing it. Prompting is a different matter: Claude Code runs the command without a terminal (TTY) on standard input, standard output, or standard error, so write the script to work with no terminal attached. If what you need is a browser-based SSO sign-in where you see a URL or code, that belongs in the other setting, `awsAuthRefresh`, which shows its output in interactive sessions but accepts no typed input.